Mei manages the asset library at a small advertising agency. Photographers and clients send her images and clips in many shapes, and she wants to know which named actions an AI assistant for Meta ads has for bringing files in and organizing them.

The listing for Lena, by Extuitive, a plugin in the Claude marketplace, includes these upload-related tools:

```
create_upload_batch
complete_upload
create_upload_share_link
get_upload_share_link
get_upload_content
group_aspect_ratio_variants
```

The names track features that the listing describes. Lena supports bulk uploads of ad creative, and users can send one-time upload links to clients and production partners so that files land in the shared library and ad account. The last tool corresponds to grouping multiple aspect ratios, meaning width-to-height shapes, of the same creative into one ad.